An operator for a property management platform is finishing a restore of self-hosted Claude Managed Agents on Kubernetes. The dispatcher, sandbox pods and servers are all stopped, yet one of her rename statements fails because a database is in use. Her team runs a connection pooler in front of PostgreSQL.

The swap itself is two statements, run as a database administrator connected to the `postgres` database:

```sql
ALTER DATABASE <database> RENAME TO <database>_upgraded;
ALTER DATABASE <database>_restored RENAME TO <database>;
```

`<database>` is the name in the deployment's connection string. The first statement moves the current database aside, and the second gives the restored copy its name so that connection settings keep working.

When a database is in use, look at the connections that `pg_stat_activity` lists, such as a pooler's, and close them. Then rerun each statement that failed.